Hannah, a researcher who maintains analysis code, recently set `ANTHROPIC_DEFAULT_MODEL=sonnet` so that fresh Claude Code sessions would begin on Sonnet. Then she ran `claude --resume` on a week-old conversation saved on Opus and found it running on Sonnet as well.

That is expected. When `ANTHROPIC_DEFAULT_MODEL` sets the starting model, resumed sessions start on that model too, even though a resumed session ordinarily keeps the model it was saved on. The variable requires Claude Code v2.1.236 or later, and it sets the starting model only when nothing else selects one: no `--model` flag, no `ANTHROPIC_MODEL`, no `model` value in any settings file, and no organization default model. Hannah had none of those.

To bring the conversation back on Opus, she passes `--model opus` when resuming, or sets `ANTHROPIC_MODEL`.